**What `"drop_block"` costs**

`"drop_block"` is a value of the Claude API's `thinking.block_binding.prefix_mismatch_behavior` setting (beta `thinking-binding-controls-2026-08-01`). It keeps a request succeeding when a replayed `thinking` block no longer matches the history before it, but the edit remains. The model serving the request can spend more output tokens working out reasoning it can no longer read, and this recurs on every turn if something changes on every turn. The prompt cache is invalidated from the first dropped block onward. Output quality and latency can be affected too.